A per-case table with click-through transcripts, and no comparison between variants, is the expected output when the flow directory contains just one variant, the baseline. The claude-api skill's `report.html` acts as a plain eval viewer under that condition. The full viewer opens transcripts on click, while the lite report offers trace-file links in their place. The file lives at `.claude/hillclimb/<flow>/report.html`.